For short, simple requests, Claude Sonnet 5.6 can answer without thinking at all, provided the Messages API call asks for the least reasoning available. The trade is verification: at that setting the model reviews its own work less. Only one request parameter adjusts the amount of thinking on Claude Sonnet 5.6, and that parameter is effort. To minimize thinking from Python, pass the following to `client.messages.create`:

```python
output_config={"effort": "low"}
```

Skipping is something the model can do on simpler requests, not a guarantee for every one.